"Approval handling: not needed, nothing is set to ask every time," reads a comment in the client code for a museum's audio-guide script generator. The comment overlooks one case.

Claude Managed Agents (beta header `anthropic-beta: managed-agents-2026-04-01`) marks a tool call that is waiting for the client with `"evaluated_permission": "ask"`. Two permission-policy situations lead there. One is the `always_ask` policy. The other is the `auto` policy when it reaches no determination about the call. The museum's agent configures its toolset this way:

```json
{
  "type": "agent_toolset_20260401",
  "default_config": { "permission_policy": { "type": "auto" } }
}
```

Its calls can therefore still pause. The client needs a handler that POSTs a `user.tool_confirmation` event to `/v1/sessions/$SESSION_ID/events`, with the paused event's `id` as `tool_use_id` and a `result` of `allow` or `deny`. If the run is unattended, the handler sends `deny`.